**Q: LinkedIn, Twitter/X, Instagram: what changes between them in the draft-content skill?**

A: Each of those three gets its own instruction in the draft-content skill, which is part of the marketing plugin in Anthropic's anthropics/knowledge-work-plugins repository. A LinkedIn post takes professional framing and uses paragraph breaks for readability. On Twitter/X, the post is to be concise and punchy and must stay within the character limit. An Instagram post uses visual-first language, is story-driven, and includes a hashtag block, meaning the hashtags grouped together. Facebook is also a platform you can choose, though the skill gives no separate style line for it.